A web developer at an online retailer adds Zoom's script to the storefront, and each call he makes to it raises an error in the browser console. This is the symptom of Campaign SDK methods throwing, and the Zoom plugin's Contact Center troubleshooting guide, "Common Drift and Breaks", gives three likely explanations. His code may be calling methods before the `zoomCampaignSdk:ready` event. The API key may be invalid, or the campaign configuration may be missing. The script itself may also be blocked, whether by CSP (the site's Content Security Policy), by ad-blockers, or by the tag-manager path. The three causes point at different places: timing in his own code, credentials and configuration, and how the script gets loaded. The Zoom plugin is a partner-built Claude plugin in anthropics/knowledge-work-plugins.